**Is there a way to see progress during a Claude Security scan? And where does the report end up?**

When a Claude Security plugin scan starts in a Claude Code terminal session, the plugin's live view opens and shows a live map of the code. The live view is on by default and needs Claude Code v2.1.292 or later. To follow the scan stage by stage in the terminal, you can also run:

```text
/workflows
```

The results are written to a timestamped directory, named in the form `CLAUDE-SECURITY-<timestamp>/`, inside the folder where you started Claude Code.